With a small testing budget and a large codebase, the developer of a travel-expense agent on Claude Sonnet 5.5 must find which code rewrites old turns and costs Claude its earlier reasoning.

Under preserved thinking, an edit to the system prompt, tools or earlier messages invalidates every `thinking` block after it. Evidence of such edits comes from three places, strongest first:

1. The API's own diagnosis, obtained by replaying conversations with the `thinking-binding-controls-2026-08-01` beta. On the Claude API it names a shape such as `pattern=first_message_rewritten`.
2. The diff of consecutive request bodies.
3. The code.

The order of work differs from the order of evidence. The developer does the diff and the code read first, because they show where to look before any money goes on replays. Once the API has named the shape of a break, the same two localize it to a line of code.